**Overwrite the old file, keep the old values**

The Terraform file gets replaced while your apply values stay the same when you update a customer-owned Google Cloud Storage bucket for Enterprise Frontier Safeguards (beta). First add any new Anthropic accounts wherever you listed the others. **Finish setup** in the Claude Console takes your project ID and supplies the download. Run `terraform init` and your apply command. A plan that fails, destroys, or replaces anything gets a `no` and goes to your Anthropic account team. Ten minutes after applying, test or activate again. Do this when **Test setup** or the activate request cites an earlier setup template.